**`files_api_enabled` and `skills_api_enabled`**

`files_api_enabled` and `skills_api_enabled` are two update types that can appear in the `updates` array of a `ClaudeOrganizationSettingsUpdated` activity, returned by the Claude API's `GET /v1/compliance/activities` endpoint. The first records that the Files API was turned on or off for the organization; the second records the same for the Skills API. In both, `current_value` and `previous_value` are optional and hold a boolean or null.

```json
[
  {"type": "files_api_enabled", "current_value": false, "previous_value": true},
  {"type": "skills_api_enabled", "current_value": true, "previous_value": false}
]
```